**Timeline: Where Tool Design Matters, from Planning to Call**

The tool-design reference of the `build-mcp-server` skill, found in the `mcp-server-dev` plugin of the anthropics/claude-plugins-official GitHub repository, gives advice that applies at different moments in an MCP server's life.

**At planning.** The developer counts tools. One tool per action is the sweet spot for 1–15. A set of 15–30 remains workable but should be audited for near-duplicates that could merge. At 30+, the advice is to move to search + execute, with the option of promoting the top 3–5 to dedicated tools.

**At review, if the server is submitted to the Anthropic Directory.** Descriptions that instruct Claude how to behave are treated as prompt injection. Examples include "always do X", "you must call Y first", overriding system instructions and promoting products. A tool accepting freeform API endpoints or params fails unless its description references the target API's documentation.

**Before the conversation starts.** Thirty tools with rich schemas can already have eaten 3–5k tokens.

**On every turn.** Claude spends tokens on each tool schema again. This context-window cost, and not a hard protocol limit, explains the ceiling on tool count.

**Around the call.** The host consults the tool's annotations, which are hints it uses for UX. With `readOnlyHint: true` (no side effects) it may auto-approve. With `destructiveHint: true` (deletes or overwrites) it shows a confirmation dialog. With `openWorldHint: true` (talks to the web, APIs or the rest of the external world) it may show a network indicator. Annotations default to unset, in which case the host assumes the worst.

**After a transient error.** The host may retry a tool marked `idempotentHint: true`, which declares the call safe to retry.